Suppose a support tool wants to highlight the passages behind an answer from `claude-opus-5-6`. The tool sent the Claude Messages API a `search_result` block, with citations enabled, whose `content` array held several text blocks, and the answer relied on only some of them. The returned citation states where the covered range begins and where it stops, as positions in that array, and it also repeats the wording of exactly those blocks. The positions arrive in `start_block_index` and `end_block_index`, and the repeated wording arrives in `cited_text`, all within a `search_result_location` object.